The `managed-agents-2026-04-01` header value opts requests into the Claude Managed Agents beta, and working with vaults requires it. Vaults are the per-user collections of credentials that sessions reference by ID. The value is a beta header, a mechanism that gives access to experimental features and new model capabilities before they become part of the standard API.